"Limited output" is a reason for the non-promptable classification on Claude Platform that applies even where end customers, the users of a developer's product, write requests in their own words. A retail shopping assistant is one case: the shopper describes what they want, and the reply is matching listings from the developer's catalog. Travel search is another: the user describes a trip, and the reply is hotels or flights from the developer's inventory.